**MCP Inspector has no tool-result cap**

MCP Inspector does not cap the size of tool results, while Claude Desktop does, according to the payload-budgeting reference of the `build-mcp-app` skill in Anthropic's mcp-server-dev plugin. Because of that difference, an MCP app (an MCP server with an interactive widget rendered in chat) can run correctly in Inspector and then break in Desktop. The reference lists payload size as the likely cause of that pattern. Desktop's truncation point is roughly 150,000 characters of tool-result text.